A developer whose Claude API token headers show a workspace's per-minute limit may need to find out which workspace the request was counted against. The answer depends on the credential: the API key or access token sent with the request resolves to a workspace. That workspace's ID comes back in the response, in the `anthropic-workspace-id` header.